At a craft brewery, a developer starts the batch-analysis agent's worker from `/home/ops/brewlab`. Claude can't find its skill files, and the developer had assumed everything would land in `/workspace`.

The brewery uses a self-hosted sandbox in Claude Managed Agents (beta), where a worker process on your own host runs the agent's tools. That worker uses the current directory unless you set `--workdir` on the `ant` CLI or `workdir` (Go: `Workdir`) in an SDK worker. `/workspace` appears in the self-hosted samples, but it is not the default.

Anthropic's cloud sandboxes keep skills and repositories in `/workspace`, so a different directory needs an update to the agent's system prompt that tells Claude where the skill files are. Alternatively, point the worker at `/workspace`, which must exist before the CLI worker starts:

```bash
ant beta:worker poll --workdir /workspace
```

On macOS the root volume is read-only, so choose a writable directory there.